**Only auditing a small range with audit-xls. What formula problems does it look for?**

Formula-level checks in the audit-xls skill (earnings-reviewer plugin, anthropics/financial-services) run at every scope, so a selected range gets the same list as a single sheet or a whole model. Among the items on that list:

- Error values: `#REF!`, `#VALUE!`, `#N/A`, `#DIV/0!` and `#NAME?`.
- Numbers hardcoded inside a formula. In `=A1*1.05`, the `1.05` should be a cell reference.
- Inconsistent formulas, meaning one that breaks the pattern of its neighbors in a row or column.
- Off-by-one ranges, where a `SUM` or `AVERAGE` misses the first or last row.